**`Error` in MCP 2026-07-28**

`Error` is the error object of the Model Context Protocol (MCP) schema, version 2026-07-28. Its required numeric `code` gives the error type that occurred. Its required `message` string is a short description that SHOULD be limited to a concise single sentence. The optional `data` member carries additional information whose value is defined by the sender, such as detailed error information or nested errors.

```typescript
interface Error {
  code: number;
  message: string;
  data?: unknown;
}
```